Anthropic's WideSearch run took place on August 1 to 2, 2026, and covered 200 problems with 3 runs for each configuration. WideSearch is a benchmark of broad web-research tasks in which the answer is a table with many rows, graded on how complete and how accurate it is. It was published by Wong et al. in 2025 as arXiv:2508.07999. The results feed the cost and quality measurements that Anthropic reports for Claude Platform.